**Resuming a session on another host through S3**

To start a Claude Agent SDK session on one machine and continue it on another, TypeScript code can mirror the transcript to an S3 bucket that its AWS account owns. The first `query()` receives the store as `options: { sessionStore: store }`. The later one adds the session's ID as `resume` and must run from a matching working directory. The store is an `S3SessionStore`, a reference adapter copied from `examples/session-stores/s3` (it is not a published package) and built around an `S3Client` from `@aws-sdk/client-s3`. Here `bucket` holds the bucket's name:

```typescript
const store = new S3SessionStore({
  bucket,
  prefix: "transcripts",
  client: new S3Client({ region: "us-east-1" }),
});

for await (const message of query({
  prompt: "Continue where we left off",
  options: { sessionStore: store, resume: "previous-session-id" },
})) {
  // ...
}
```